**Q: My old agent loop saved only text and tool calls from each reply. Porting to Claude Fable 5.1 with a batching reminder, what gets appended now, and when do I exit?**

Stop filtering: store `response.content` exactly as returned, thinking blocks included. Exit when `stop_reason` is anything other than `"tool_use"`. Otherwise append a user turn containing only tool results, then the reminder as a turn-scoped system message, which the Claude API clears once a later user message exists. This is beta. In the Python SDK, with `client`, `tools`, and `messages` already defined:

```python
BATCH_NUDGE = (
    "First privately list what you need next; then request every item "
    "that doesn't depend on another's result in this one response."
)

while True:
    response = client.beta.messages.create(
        model="claude-fable-5-1",
        max_tokens=16000,
        betas=["mid-conversation-system-clear-at-2026-08-21"],
        tools=tools,
        messages=messages,
    )
    messages.append({"role": "assistant", "content": response.content})
    if response.stop_reason != "tool_use":
        break
    tool_results = []
    # Add one tool_result block here for each tool_use block.
    messages.append({"role": "user", "content": tool_results})
    messages.append(
        {"role": "system", "content": BATCH_NUDGE, "clear_at": "next_user_message"}
    )
```